**Getting Claude Code telemetry to a collector through the proxy**

Telemetry from self-hosted Claude Code sessions has to travel over HTTP when the self-hosted Agent Proxy (public beta) carries their traffic, because gRPC clients fail there. The setup has two halves. A Claude Tag bundle, meaning a named set of access such as allowed domains, must apply to the sessions and permit `POST` to your collector's host and port. The exporter must also point at the collector's HTTP endpoint through `OTEL_EXPORTER_OTLP_ENDPOINT` and use this protocol value instead of `grpc`:

```
OTEL_EXPORTER_OTLP_PROTOCOL=http/protobuf
```